Observe mode is a way to start with Claude Approvals, the agent in Anthropic's Claude Ship that applies an approval policy written as a file in the repository. In this mode, a team gets a report of what its policy would decide. Observe mode is not free: as announced on November 23, 2026, the agents are billed on tokens through usage credits in observe mode too.